Before an AI security server acts on a file's Microsoft Purview labels, it needs to know how the label read went. In the beta file checks of Claude Enterprise Inference hooks, four outcomes are possible: `found`, `unreadable`, `not_applicable`, and `not_checked`. Two of them, `unreadable` and `not_checked`, need an explicit decision in the rule, and any unfamiliar value gets the same treatment as `not_checked`. The outcome arrives with every file frame (the message sent per covered upload) in `file.sensitivity_labels.type`.